**Q: My Claude agent loop uses compaction, and I need to make a change that will invalidate the prompt cache. I figured I'd bundle it into the request that triggers the compaction. Good plan?**

Wait one more request. The request that triggers compaction still carries the whole conversation, so a cache-invalidating change there writes all of it to the cache again. In Anthropic's measurement, on an earlier Claude model that doesn't run the prefix check, that timing cost nearly as much as changing mid-session.

Aim for a natural break, such as the first request after the compaction, which was the cheapest timing measured.

On Claude models that do run the prefix check, editing the system prompt or `tools` can return a 400 error even then. Send those changes in `messages` where your platform supports it.